The link https://platform.claude.com/docs/en/release-notes/system-prompts/overview#claude-fable-5 opens the system prompt for Claude Fable 5. What it shows is the prompt that the model uses on claude.ai and in the Claude apps. As the `release-notes` part of the path indicates, the text belongs to the Claude Platform release notes, on their system prompts overview page, and the `#claude-fable-5` ending points to the entry for this particular model.